A `compaction` block pairs a readable summary with a signature. On-demand compaction, a Claude API beta that uses the `compact-2026-09-04` header, returns it in this shape (both strings are shortened here):

```json
{
  "type": "compaction",
  "content": "Summary of the conversation: the user is designing the data model for a recipe app.",
  "signature": "EuYBCkQY..."
}
```

`content` is text that a person can read, and `signature` accompanies it. Later requests must carry the block unmodified, just as the API returned it.